# Fewer HTTP calls does not mean unlimited queued Claude requests

Packing thousands of Claude Messages requests into one batch keeps the number of HTTP calls low, yet the job is still subject to rate limits. Besides the HTTP requests that a client sends to the Batches API, the limits also apply to how many requests within a batch are waiting for processing. These two measures together make up the rate limits of the Message Batches API.